`config.cloud.networking` is the network configuration policy block of the `anthropic_beta_environment` data source in the Anthropic Terraform provider (public beta). It offers two read-only nested blocks, one per network policy type: `limited` and `unrestricted`. The `limited` block carries attributes of its own, such as `allowed_hosts`, but the nested schema for `unrestricted` lists no attributes.

```text
config.cloud.networking.limited       (Attributes)
config.cloud.networking.unrestricted  (Attributes, no attributes listed)
```